**Adaptive thinking and the wording of a tool request**

Adaptive thinking on Claude Sonnet 5.5 responds to what the user message asks for. With a weather tool available, a bare "what's the weather in Paris?" usually goes straight to the tool call, and no thinking comes first. Giving Claude a small decision that depends on the tool's result makes it reason before calling. An example is telling it that you are hosting an outdoor dinner in Paris this evening and are deciding whether to move it indoors.